**Local environment editor: format, storage and reach**

Claude Desktop's local environment editor, part of the Code tab, accepts one `KEY=value` pair per line and saves them when you click **Save changes**. The saved variables are stored encrypted on your machine. Local sessions, which run on your own computer, receive them, although a value that Desktop sets itself, such as `API_TIMEOUT_MS`, can replace yours. Dev servers receive them only after Desktop is restarted.

```
FIRST_KEY=value1
SECOND_KEY=value2
```